For the runbook of a ski resort concierge app, a site reliability engineer needs the exact line that shows which multi-agent background jobs are open. The team's self-hosted Claude Managed Agents server is deployed on Kubernetes.

These jobs are workflow runs, created by dynamic workflows (beta) when an agent writes a script that starts many agents. The server's `sched` command lists them when executed inside the deployment:

```bash
kubectl -n cma-server exec deployment/cma-server -- /usr/local/bin/cma-server sched -config /etc/cma-server/config.yaml runs
```

The list provides session IDs and run IDs. To stop work, the engineer runs the same line with `end-run <session-id> <run-id>` or `end-run <session-id> --all` where `runs` stood. A run ended this way cannot be resumed.

The runbook needs one caveat. If the server values file sets `earlierNames: true`, the command must use the earlier object names in place of the ones shown here.